**Q: Support asked me to identify the exact Claude Tag API request that failed. Is pasting the error message enough?**

Give them the `request_id` as well. It's in the response body of the failed call, and it's the value to quote whenever you contact support about the Claude Tag API, a beta available only to Claude Enterprise organizations. If your code kept only the message text, change it to keep the `request_id` from the body too.

Before you write, check whether the response has `error.details.error_code`. That field can appear where one HTTP status has several causes, and a code such as `domain_read_only` or `credential_limit_exceeded` has a known fix that may solve the problem without a ticket. With no code, go by the status.